Workload Identity Federation (WIF) on the Claude Platform leaves a record of activity for each workload. A workload's external identity is bound to a service account, and every exchange and every request is logged against that service account. These entries appear in the organization's audit logs, so a workload has an audit trail of its own instead of sharing an API key.